Accountants using a month-end commentary writer care most about when the whole draft is done, though they also glance at the screen for the first lines. A developer tries a change to this Claude API application that finishes the full task sooner but delays the first visible output. The primary goal improved while a second watched wait moved the wrong way. What decides the matter is the worst acceptable value for that second wait. If the product owner stated one, the change is judged against it. If nobody did, the assumption is no worse than today, and this candidate misses it. The developer states that assumption openly, shows what relaxing it would buy, and leaves the decision to the owner, because relaxing a limit is the owner's call.